**Height, padding and radius in `.claude-button`**

`.claude-button` shapes the box of the sign-in and Linked billing button in the Claude Platform OAuth beta with these declarations:

```css
min-height: calc(40em / 14);
padding: calc(8em / 14) calc(12em / 14);
border-radius: calc(8em / 14);
```

With the default 14-pixel font size and a page root font size of 16 pixels, they give a height of 40 pixels, 8 pixels of padding above and below, 12 pixels at the sides, and an 8-pixel corner radius. All of these scale if the button's font size changes.